Beth looks after the computers for a small veterinary practice and keeps a log of every tool the office uses, with a release number and date beside each. The practice owner has started using Claude for invoices and hiring, and Beth needs to fill in that row.

The tool is Anthropic's Small Business plugin, titled "Small Business — Your AI Business Assistant," which gives Claude 44 skills for helping run a small business. Its README, at small-business/README.md in the GitHub repository anthropics/knowledge-work-plugins, closes with this line: "Current version: 1.35.4 — 2026-12-16." According to that README, the version number is 1.35.4 and its date is 2026-12-16, which Beth can compare with what the practice has installed.